A leftover [bracket] placeholder, a template slot with no data or a citation not recorded for the footnotes means a pitch deck mapping is incomplete. A figure that differs from the original document, a wrong year or period, a misspelled company name, or an unverified consensus, projection or multiple means it fails on accuracy. These checks make up the Data Completeness and Data Accuracy categories of the Mapping Verification Checklist in the Pitch Agent plugin's pitch-deck skill, published in the anthropics/financial-services repository.